# Code review: a Rust MCP chatbot client

The change under review connects a Rust program to a Model Context Protocol (MCP) server through `rmcp` 3.4 and sends queries to `claude-haiku-5-5` through the Messages API. Four comments follow, each with the form used in the example client `mcp-client-rust`.

**Typed conversation history.** The draft parses reply blocks into a custom enum and serializes them again for the next request. Anything the enum does not model is dropped. An assistant turn must go back exactly as received, with a thinking block's `signature` preserved, so store raw JSON:

```rust
#[derive(Serialize, Clone)]
struct Message {
    role: &'static str,
    content: Vec<Value>,
}
```

**No client identity.** There is no `ClientConfig`, which means the program introduces itself under rmcp's crate name and version. Add one:

```rust
let config = ClientConfig::new(
    ClientCapabilities::default(),
    Implementation::new("mcp-client-rust", "1.0.0"),
);
```

**Connecting with `serve`.** That method is limited to the legacy handshake. A server reached this way cannot offer what the 2026-07-28 revision adds, an array-rooted `outputSchema` among it. Call `config.serve_with_lifecycle` with `ClientLifecycleMode::Auto`.

**Validating every result.** An `outputSchema` is the JSON Schema that a tool may declare for its structured results. The draft applies its check to all results, failures included. Two cases should return early: a tool for which no validator was compiled, and a result with `is_error` set, which holds a message where data would otherwise be.

```rust
let Some(validator) = self.output_schemas.get(name) else {
    return Ok(());
};
if result.is_error.unwrap_or(false) {
    return Ok(());
}
```

Here `output_schemas` is a `HashMap<String, Validator>` keyed by tool name, with `Validator` coming from the `jsonschema` crate.